**New IT lead starts Monday. Can the invite make her a membership admin right away?**

*I send our Claude Enterprise invites through the Admin API and figured I'd just set the role there.*

It can't. For Claude Enterprise organizations, the Admin API assigns only two roles, `user` and `managed`, and that limit applies both when you create an invite and when you update a member's role. Owner and membership admin are administrative roles, which are assigned in claude.ai organization settings.

Plan for the consequence as well: once she holds an administrative role, the API can neither modify nor remove her. Any script that bulk-updates roles or offboards people through the Admin API has to leave members with administrative roles out.